Joe Tustin, Cyera's Principal Technologist for Applied AI, said employee reactions to Claude at the AI security company covered "the whole spectrum." Some people were already using Claude or some other sort of AI, and they produced a huge spike in users once Cyera enabled it. A second group, which Tustin found very interesting, regarded Claude as a new tool and did not trust it.